**Q: I need to draft the announcement for staff about replacing our beta MCP tunnel. Do they have to do anything, or is it invisible to them?**

Tell them that they'll need to connect again. Replacing a Claude Enterprise tunnel marked "This is a beta tunnel" creates a tunnel with a new domain, and that domain gives each connector a new URL. The handover works like this: an Owner (Owner or Primary Owner) adds each connector that wasn't added during setup, and you ask members to connect to the new ones. The old connectors stay until members have connected. After that, an Owner opens **Organization settings > Connectors** in claude.ai and removes each custom connector that points at the old domain.